**How SEP-3398 relates to SEP-1850**

SEP-3398 (Release Cycle Updates), a Model Context Protocol (MCP) process proposal accepted on 2026-10-14, updates the sponsorship and scheduling portions of SEP-1850. It retains canonical upstream pull requests (PRs), PR-based numbering, sponsor-managed statuses, and existing finalization requirements. Final SEPs remain historical records, so adopting the new process updates the current contributor guidance rather than rewriting those records.